To see which sample Claude Code configuration applies which restriction, an administrator can read the comparison table in the `examples/settings` README of the anthropics/claude-code GitHub repository. It marks seven restrictions against three community-maintained example files, which may be unsupported or incorrect according to a warning placed above the table. The three files are named `settings-lax.json`, `settings-strict.json` and `settings-bash-sandbox.json`.